Readers of an astronomy club's generated observing almanac reported that several pages appeared twice. The volunteer developer had been gluing the partial text from the first response onto the text from the follow-up response.

The duplication comes from how Resumable Messages, a beta Claude API feature enabled with the `resumption-2026-10-08` header, delivers a resumed turn. The block that was interrupted arrives whole in the later response: it already includes the output from before the pause, followed by the new output. Prepending the earlier `incomplete_text` item repeats that material.

The right assembly uses only complete blocks. If response 1 finished a `thinking` block and paused inside the text, and response 2 returns the full `text` block, the assistant turn is those two blocks. A `stop_reason` of `end_turn` signals that the turn is finished.